`requiredMinimumVersion` is a Claude Code managed setting that closes a gap for organizations using the Claude Enterprise HIPAA configuration. Versions older than v2.1.285 ignore `allowedProviders`, so they can still start on a cloud provider or gateway. Adding the key to the same managed settings makes v2.1.163 through v2.1.284 refuse to start:

```json
{
  "allowedProviders": ["anthropic"],
  "requiredMinimumVersion": "2.1.285"
}
```

Versions before v2.1.163 ignore `requiredMinimumVersion` as well as `allowedProviders`, so computers running them must be updated.